**Claude Enterprise org. Need an admin gone today. Admin API call or UI?**

UI. The Admin API doesn't support removing admins from a Claude Enterprise organization, so do it in claude.ai organization settings at https://claude.ai/admin-settings.

The limit can surprise people, because the Admin API's members endpoints do apply to Claude Enterprise organizations when called with an Enterprise Admin API key. Removing an admin is outside what the API does for this kind of organization. Claude Console organizations differ: there the API can remove an admin given the right credential, although in a few organizations the request returns a 400 error with any credential.